The Claude for commerce merchant agent, the store-side agent in an open-source blueprint for commerce agents on Claude, explains how the business is doing. It can say why a metric moved, which segment drove the change, and how pace compares with a comparable period. An optional component, the analysis delegate, runs read-only queries under a time and size budget.